**Decision guide: is the three-statement model complete?**

The 3-statement-model skill in Anthropic's financial-services repository sets a final review that a populated template must pass before it counts as complete. The questions below cover that review and two related topics, scenario ordering and circular interest.

**Does the template have scenarios?** If so, toggle through all of them and confirm that the checks pass in every case. Then compare the cases. Net income, EBITDA and free cash flow (FCF) should be highest in Upside, lower in Base and lowest in Downside. Gross margin, EBITDA margin and net income margin follow the same ranking. Leverage credit metrics run in the opposite direction, with Upside below Base and Base below Downside.

**Is there a circular reference from interest expense?** Interest feeds net income, net income feeds cash, cash feeds the debt balance, and the debt balance feeds interest again. The skill's remedy is to open File → Options → Formulas in Excel, select Enable iterative calculation, set maximum iterations to 100 and maximum change to 0.001, and add a circuit breaker toggle in the Assumptions tab.

**Do any cells show errors?** Each #REF!, #DIV/0!, #VALUE! or #NAME? error must be reviewed and then either resolved or documented.

**Could an input have been missed?** Search for placeholder values to confirm that every input cell has been populated.

**Do the tabs agree on units?** Verify consistency across all of them.

**Are more changes planned?** Save a clean version of the model first.